**We point Claude Code at our own gateway with `ANTHROPIC_BASE_URL`. Last I knew, tool search wasn't on by default in that setup. Still true? And what if our gateway rejects it?**

That default changed in Claude Code 2.1.304, released October 19, 2026. The release turned tool search on by default for sessions behind a custom `ANTHROPIC_BASE_URL`. It also came with a fallback for gateways that refuse such requests: when the gateway answers with a 400 or a 422, Claude Code retries the request without tool search. Those two status codes are the ones named for the retry. Check `claude --version` to see whether your installation includes the change.